**Zoom Contact Center on iOS: `entryId` or `apiKey`?**

It depends on the use case, according to the Contact Center iOS preflight runbook in the partner-built Zoom plugin (anthropics/knowledge-work-plugins). An `entryId` is the credential for chat, video and ZVA entry points. An `apiKey` is the one for scheduled callback and for campaign/tag use cases. There is a further condition: if your integration needs in-client app behavior, the runbook also has you verify the Zoom App credentials and the required scopes. Confirming these credentials is the runbook's second check, right after confirming the integration surface.